A developer maintains a legal-drafting assistant on the Claude API. Customers ask it for drafts, and the team also runs its own nightly quality tests. He wants to know whether one linked customer could be charged for everything, or whether he can split the costs.

With linked billing, the beta feature that bills usage to a customer's Claude Platform organization, the product chooses who pays on each request. One request can be charged to the customer and the next to the product's own organization.

The choice has a limit: a product may bill a customer only for requests that the customer directs. A draft that a customer asks for can go on that customer's bill. The team's own nightly tests, which no customer directs, can't. The developer adds `billing_policy` to the requests that the customer pays for.